A graduate student in history keeps her reading notes in Mem, the AI notebook listed in the Claude Marketplace. Before connecting it, she wants to know exactly what Claude could do to an individual note, including whether removal is among the options.

Mem's integration with Claude provides eight tools that act on notes. Three are for finding and reading: `list_notes`, `search_notes` and `get_note`. Two are for writing: `create_note` and `update_note`. The remaining three concern removal and recovery: `trash_note`, `restore_note` and `delete_note`. So the answer to her question is yes, and the listing shows trashing and deleting as separate tools, alongside one for restoring.

She does not have to type these names in conversation. The Mem listing says users search, capture, save and edit simply by asking Claude, so a request to find her notes on a particular archive can be written in plain language.